**Q: I maintain an older Agent Skill and refine it by feeding Claude practice prompts I make up. Good enough?**

For iterating on an existing Agent Skill, give Claude actual tasks from your real workflows, not test scenarios. The instance with the Skill loaded, called Claude B, does the work while you note where it struggles, where it succeeds and where it makes unexpected choices. Bring those notes to Claude A, the instance that helps refine the Skill, then apply the changes and test again with Claude B on similar requests. This observe-refine-test cycle repeats as you encounter new scenarios, so each round improves the Skill on the basis of real agent behavior instead of assumptions.